**Is a credential proxy worth running?**

*I thought a proxy for Claude Code agents did nothing except hide an API key. That seems like a lot of infrastructure for one benefit.*

Hiding the key is one of four benefits. In the proxy pattern for Claude Code and Agent SDK deployments, a proxy outside the agent's security boundary adds credentials to outgoing requests, and this gives you the following:

1. The agent never sees the actual credentials.
2. The proxy can enforce an allowlist of permitted endpoints.
3. The proxy can log all requests for auditing.
4. Credentials live in one secure location instead of being distributed to each agent.

The allowlist and the logging are capabilities of the proxy, so you get them by setting it up to do those things.